**`key` syntax: single names, `+` and spaces**

`key` reads its `text` input in one of three ways within the browser use tool (`browser_toolset_20260801`) on the Claude API. A lone name presses that key. Names joined by `+` form a chord. Names separated by spaces form a sequence.

```json
{ "text": "Enter" }
```
```json
{ "text": "ctrl+a" }
```
```json
{ "text": "Backspace Backspace" }
```

Keeping a key or chord pressed for some number of seconds is handled by a different member, `hold_key`.